Mei is writing a thin HTTP client for her team's tooling and has reached the function that looks up details of a document in a Claude project. She needs to decide which request headers the function's signature should accept and which of them can be left unset.

For the Claude API compliance endpoint Get project document metadata, `GET /v1/compliance/apps/projects/documents/{document_id}/metadata`, two headers are listed. `anthropic-version` is a string. `x-api-key` is also a string, and it is marked optional. Mei can therefore always send `anthropic-version` and treat `x-api-key` as something a caller may omit.

This curl request sends the version header, omits `x-api-key`, and passes the compliance API key as a Bearer token in `Authorization`:

```bash
curl https://api.anthropic.com/v1/compliance/apps/projects/documents/$DOCUMENT_ID/metadata \
    -H 'anthropic-version: 2026-10-21' \
    -H "Authorization: Bearer $ANTHROPIC_COMPLIANCE_API_KEY"
```